Dana administers her startup's Claude Console organization, and a teammate has asked her to let a customer-support app charge its Claude usage to the company. The app supports linked billing, a beta feature that does this without sharing an API key. Because Dana has the Admin role (Billing also works), she can approve it:

1. In the app, click the button to link the Claude organization.
2. Sign in to Claude and, if there are several organizations, pick one.
3. Read how billing works, then set a monthly spend limit or select "Continue without a limit." An app still in testing requires a limit of $50 or less.
4. Review the approval screen, which names the app, asks permission to bill the organization, and says existing billing terms apply.
5. Select "Link and authorize" to return to the app.

Admin and Billing members usually get a confirmation email.